When Claude Cowork launches in an organization, someone on each team should already be fluent in it, able to explain how it differs from Chat, and aware of the help contacts and the way issues get reported. That readiness comes from granting a small group of enthusiastic adopters access early and briefing them on those points. The group also gets its own channel for trading wins, tips and frequent questions, plus recognition and rewards for what it contributes. These peer supporters are the rollout's champions.